Reading AWS credentials from the environment in the Anthropic PHP SDK needs one package beyond the SDK:

```bash
composer require aws/aws-sdk-php
```

With it installed, a PHP service can talk to Claude on Amazon Bedrock through the Messages-API endpoint by naming a region such as `us-east-1`. The class for that endpoint is `MantleClient`, in the `Anthropic\Bedrock` namespace:

```php
use Anthropic\Bedrock\MantleClient;

$client = new MantleClient(awsRegion: 'us-east-1');
```